A systems administrator is asked to let an AI assistant in Slack look things up and make changes in the company's tools. She dreads the idea of walking eighty employees through a connection process one at a time.

In Claude Tag, Anthropic's product for using Claude in Slack as @Claude, tools with an API are configured using Agent Identity. With tools configured this way, Claude can query, act and report back in the thread where the work is happening. Claude acts under its own identity in the organization's systems.

The setup falls to admins, who configure access once. Everyone else just types @Claude. The administrator does the configuration herself, and her eighty colleagues make their requests in Slack threads and read Claude's reports there.